**Getting a disabled or stopped MCP server working again**

The way to bring back a Model Context Protocol (MCP) server in Claude Code depends on whether it is disabled or stopped. A disabled server needs to be re-enabled with `/mcp` before its tools can be used, and Claude Code words that state as `MCP server "<name>" is disabled — re-enable it via /mcp to use its tools`. A stopped server offers two routes, calling one of its tools or reconnecting it, and that state appears as `MCP server "<name>" has stopped. Call one of its tools or reconnect it.`